An internal knowledge portal at an energy company ranks the most used Claude projects. The numbers have slid for weeks, while teams say they are doing more project work than before.

The portal may be seeing only one of two kinds of project. The Claude Enterprise Analytics API has an endpoint for each:

- `/v1/organizations/analytics/apps/chat/projects` reports classic projects only. A classic project bundles chats.
- `/v1/organizations/analytics/projects` reports the new projects experience, where a project is one ongoing conversation in which Claude coordinates related work and starts a thread for each task.

Usage in the new experience is left out of the classic figures, so those can fall as people adopt it. The portal has to call both endpoints to cover the organization's full project usage. No project ID is returned by both of them.